**Claude Code worked through our gateway yesterday, and this morning it says `Your apiKeyHelper script is failing`. Is the gateway rejecting my key?**

The problem comes earlier than that. The `apiKeyHelper` setting holds a command that Claude Code runs to fetch your credential, and this error means the command didn't produce a usable key. Claude Code's requests are carrying a placeholder key as a result. In non-interactive mode the same failure appears on stderr as `apiKeyHelper failed:`.

Run the helper command yourself, directly in a terminal, and read its output to see why it fails. If it reports an expired session, re-authenticate with your credential provider.